# Design note: Terraform for Claude Managed Agents on Amazon Bedrock

**Scope.** This note describes how a configuration for the Anthropic Terraform provider should treat Claude Managed Agents on Amazon Bedrock, with attention to teardown.

**Types.** The platform has three resources and their data sources. Each name contains `beta_`, which marks a type that calls a beta API.

| Resource | Effect of `terraform destroy` | Deletion protection |
| --- | --- | --- |
| `anthropic_beta_bedrock_agent` | The agent is archived permanently | Yes |
| `anthropic_beta_bedrock_memory_store` | The store is deleted | Yes |
| `anthropic_beta_bedrock_memory` | The memory is deleted | Not among the protected types named for this platform |

**Provider block.** On this platform, the value of `workspace_id` identifies an Amazon Bedrock project. Variables and comments in the module should call it a project, so that nobody reads it as a workspace.

**Teardown.** Archiving an agent is permanent, so removing one needs the same care as deleting a memory store. The guard is the `deletion_protection` argument on agents and memory stores. As long as it is on, the provider returns an error in place of a destroy or a replacement. Running `terraform destroy` against a protected agent makes the plan fail, and no resource is destroyed. Deleting the block of a protected memory store from the configuration has the same result. A configuration edit that would require replacing a protected resource also fails at the plan stage.

**Decision.** Keep protection on for long-lived agents and stores. Treat retirement as two reviewed changes: the first turns protection off and is applied, and the second removes the resource. One apply cannot do both.